Overnight, a campus network analyst needs to find out what happened across the university's systems, but the activity records pile up faster than any person could read them. Syracuse University faces this volume: its security infrastructure ingests roughly a terabyte of log data daily. According to Anthropic's case study, one of the university's projects connects Claude to that security infrastructure, so the model sits between staff and the logs. Andrew Joncas, Syracuse's Assistant Vice President of Enterprise Data and AI, described the approach this way: "We're just taking all the data, putting AI in front of it, and getting results in minutes."